**Q: Creating a session returns 400 for one Claude Managed Agents agent, and updates to it are rejected too. Its tools include a custom `ant__lookup`. Related?**

That tool name explains both symptoms. Custom tool names can't begin with `ant__`, and an agent that already stores such a tool is restricted in two ways. A new session that would run with the tool is refused with a 400. The agent also accepts just one kind of update: one that sends `tools` without the `ant__` tool.

Send that update first, dropping the tool or redefining it under an allowed name (no `ant__` or `mcp__` prefix, no built-in agent tool's name). An update replaces `tools` entirely, so include the other tools, and resend each custom tool's `permission_policy` or it silently resets to the default.